**Q: What is "per-message effort"? I saw it on a Claude Fable 5.2 upgrade list and have no idea whether I need it.**

Effort is the parameter that controls how deeply Claude Fable 5.2 thinks. Per-message effort is a beta way to change it partway through a conversation: you send a `role: "system"` message that carries the change, and you keep your prompt cache hits.

You need it if your code currently changes `output_config.effort` from one request to the next within a conversation. Move that change into the per-message effort system message. The feature is available only on some platforms, so confirm that yours supports it first. If effort stays at one level for the whole conversation, there is no change to move.